A protocol marked "complete" by Anthropic's clinical-trial-protocol skill is still recorded as a draft. At the end of Step 5, `protocol_status` becomes "complete" while `protocol_version` reads "1.0 Draft", and the notes include:

```json
"DRAFT for planning purposes",
"Requires biostatistician review",
"Requires clinical expert review",
"Requires IRB approval",
"Requires FDA feedback"
```

The same update sets `step_2_status` through `step_5_status` to "completed", lists 1-12 in `sections_completed`, empties `sections_pending`, names "protocol_complete.md" as `final_protocol_file`, and gives `regulatory_pathway` as IDE (devices) or IND (drugs). The file receiving these values is `waypoints/02_protocol_metadata.json`, in the anthropics/healthcare repository's skill.